Each Friday a documentation lead wants a list of the wiki pages her writers changed most recently in their space, newest first, without archived material mixed in.

In Confluence Cloud, `GET /api/v2/pages` lists pages, and its parameters narrow the result. According to the confluence-api skill's endpoint reference in Anthropic's claude-tag-plugins repository, it accepts `id` (comma-separated), `space-id`, `status`, `title`, `body-format`, `sort`, `cursor` and `limit`. The `status` values are `current`, `archived`, `deleted` and `trashed`. `sort` takes `id`, `created-date`, `modified-date` or `title`, and a `-` prefix makes the order descending. `limit` has a maximum of 250.

For a space whose numeric ID is 98765, her request is:

```
GET /api/v2/pages?space-id=98765&status=current&sort=-modified-date&limit=250
```

Setting `status=current` leaves out archived pages, and the minus sign puts the latest changes at the top.